**Design note: moving Claude Desktop users from local to cloud sessions**

*Goal.* Developers stop running Claude Code sessions on their laptops in the Claude Desktop app and use cloud sessions instead.

*Turning off local sessions.* We set `disableDesktopLocalSessions` to the JSON boolean `true`, which leaves cloud sessions and SSH sessions to other hosts available. The value goes into server-managed settings (pushed through the admin console) and onto each computer, so it still applies while Desktop has only one of those sources. In Claude Desktop v3.1623.0 or later, `true` on the computer, or in server-managed settings after Desktop has fetched them, takes effect even if the other says `false`. `disableSshSavedPasswords`, which turns off saved SSH passwords, follows the same rule. Rollback requires removing `true` from every place we put it.

*Placement on devices.* For MDM delivery, those two keys and `sshHostAllowlist` belong in Claude Code's policy and not in Desktop's own device management policy. On macOS that is the `com.anthropic.claudecode` domain, and on Windows it is `HKLM\SOFTWARE\Policies\ClaudeCode`. Some laptops also carry a managed settings file. On those we still use the policy, because Desktop by default ignores these keys in the file once the policy sets any policy key.

*Governing the cloud sessions.* Our laptop files have no effect on cloud sessions, which run on Anthropic-managed VMs. Rules for them go into server-managed settings, which they do receive.

*Self-hosted option.* Sessions routed to a self-hosted environment additionally read the managed settings file in the runner image, when Claude Code's rules for combining managed sources let it apply. If those self-hosted sessions use Amazon Bedrock or Google Cloud's Agent Platform, server-managed settings don't reach them, so we can't count on the admin console there.